Helen leads the help desk at a publishing house. She is deciding whether to rely on the app to tell editors that their inactive conversations are about to be removed, so that they raise the issue themselves.

The app won't tell them. In Claude Desktop on third-party clouds, users see no warning in the app about the deletion of idle sessions that follows the end of Suspend session deletion (`sessionRetentionHold`). That setting stops working at 12 pm PT on December 17, 2026, and the idle sessions it kept are then deleted for good unless an admin has acted. The fix is in the admin's configuration: set `chatSessionRetentionDays`, `coworkSessionRetentionDays` and `codeSessionRetentionDays` to 3,650 days, then remove `sessionRetentionHold` once devices have the new periods.